At most 32 MiB of a request body can be shown to the decider, the external process that allows or denies each request. The decider asks for a body with `need_body` and gets no more than the `max` it named, whose ceiling is that 32 MiB. Request heads have a separate cap of 2 MiB. Both sizes are set by `srt-proxy`, the proxy-only mode of Anthropic's Sandbox Runtime.